# Reference: startup outcomes when Claude Code can't load server-managed settings

Server-managed settings are organization policy that Claude Code fetches at startup on Claude for Teams and Claude for Enterprise plans. The result of a failed load depends on the cache, the sign-in and `forceRemoteSettingsRefresh`, the managed key that enforces fail-closed startup.

| Situation | Outcome |
| :- | :- |
| Fetch fails, cache unexpired, default behavior | The CLI continues on the cache, with exceptions. Values withheld pending server confirmation stay withheld until a fetch succeeds. |
| Fetch fails, cache expired or absent | A saved Team or Enterprise claude.ai login usually can't start. A session that starts can lack server-managed settings but still applies endpoint-managed (device-deployed) settings. |
| Claude apps gateway returns `401` to an attended interactive launch, key off | Claude Code prints `Cloud gateway session expired — run /login to reconnect.` and opens signed out of the gateway until `/login` is run. |
| Gateway fetch fails another way, or in another kind of launch except a `claude auth` subcommand | The client exits with an error. |

Gateway clients wait for the startup fetch regardless of the key.

A payload can also arrive and be unusable. Claude Code applies none of it and keeps the cache as it was when all settings fail validation, none has a stricter fallback, and at least one key is something other than `cleanupPeriodDays` or `desktopSessionCleanupPeriodDays`. The cause `no setting in the server response could be applied as written` then appears in the startup notice, `/status` and `claude doctor`, together with the policy the session runs on. A client enforcing fail-closed startup exits instead.